A user who has not yet configured a practice profile can still see what an AI use case triage looks like before committing. Saying "provisional" runs it on generic defaults, with each output marked:

```
[PROVISIONAL — configure your profile for tailored output]
```

The alternative is `/ai-governance-legal:cold-start-interview`, billed as 2 minutes, which sets the profile up first. Claude offers this pair of options when it finds `[PLACEHOLDER]` in the profile's CLAUDE.md, as instructed by the use-case-triage skill in the ai-governance-legal plugin of Anthropic's claude-for-legal repository.